# Worked example: from a public call to sign-in with Claude Code

A developer has added a local lazy-auth MCP server to Claude Code under the name `authtest`. Such a server answers public tools anonymously and requires OAuth for protected ones. She starts with `claude -p`, which sends a single prompt and prints the answer:

```bash
claude -p "List the products from the authtest server." --allowedTools mcp__authtest__list_products
```

Claude reports the products, and no sign-in prompt appears, because `list_products` is public.

Next she runs the same command asking for her orders, with `--allowedTools mcp__authtest__get_my_orders`. No order data comes back. The tool result Claude receives reads:

```text
MCP server "authtest" needs you to sign in again (run /mcp to re-authenticate)
```

That is the expected outcome for a protected tool when nobody is signed in. To authenticate, she opens an interactive Claude Code session and runs `/mcp`.

Her authorization server now has to validate the `redirect_uri` against Claude Code's Client ID Metadata Document (CIMD), the registration details served at its `client_id` URL. Her first version compared the port as well, which cannot work reliably. Claude Code is a native client, and native apps bind an ephemeral port at runtime that the server has no way to predict.

She makes two changes. Loopback IP addresses such as `http://127.0.0.1/…` and `http://[::1]/…` are now compared with the port ignored, as RFC 8252 section 7.3 describes. The same port-agnostic rule goes on `http://localhost/…`. Although RFC 8252 section 8.3 discourages `localhost`, Claude Code's CIMD declares it, so her server accepts it for compatibility.